**Where MCP servers are configured from the Claude Code command line**

Configuring a Model Context Protocol server, usually shortened to MCP server, has its own entry among the Claude Code command-line commands. A person working in a terminal who wants to configure such servers for Claude Code uses `claude mcp`. Its subcommands include `login` and `logout`, which handle OAuth for a server, as in `claude mcp login sentry` and `claude mcp logout sentry`.